The course quiz in Claude Code 101, a Claude Academy course, is the only quiz that the course has, labeled "Quiz 1 of 1". Its listed length is 3 minutes. It is placed after the final lesson, "Hooks", and the item that comes next, closing out the course, is a completion badge.